**Q: How does the algorithmic-art skill handle a request to showcase a few particular variations?**

Anthropic's algorithmic-art skill, in the anthropics/skills GitHub repository, gives Claude two additions for the case where a user wants specific variations highlighted. The first is seed presets, which are buttons tied to a particular seed, the number that determines which variation the algorithm draws. The skill's example labels are "Variation 1: Seed 42" and "Variation 2: Seed 127". The second is a "Gallery Mode" that shows thumbnails of multiple seeds side by side. Both go inside the same single HTML artifact as the artwork. They supplement the previous, next and random seed buttons, which the artifact includes by default.